Why would one Claude Managed Agents session follow the workspace's default inference geo when its agent is pinned to a specific geo? The likely cause is how the session was created. Overriding the model for a single session swaps out the agent's complete `model` object, and the geo pin is part of that object. Nothing from the old object is merged into the new one, so an override that says nothing about geo leaves the session unpinned. The stored agent keeps its pin. The missing field is `inference_geo`, which belongs inside the `model` value of the `agent_with_overrides` object.